**Our latency dashboard for the Claude agent charts p50 and p90 only. Will it show what a new hard cutoff buys us?**

Probably not. A hard cutoff is a stop: `max_tokens` enforced by the Claude API, or a cap on calls or a task timeout enforced by your code. A stop belongs above what healthy tasks need, and one set there rarely moves p50 (the median task) or p90. Its benefit appears in the worst case, so that is where to judge it. Add the slowest tasks to the dashboard before you ship the cutoff. Resist tightening the stop until the median moves, since every time a stop fires it costs an answer. Check the eval as well to see what the limit does to quality.